Omar finishes a bug fix in Claude Code and wants a fresh start for an unrelated refactor. He hesitates, worried that starting over will erase the morning's discussion and the prompts he likes to reuse.

The `/clear` command fits here. Running it starts a new session, and the previous session's conversation is preserved and can be resumed, so the bug-fix discussion is still available later.

His prompt history survives as well, in a particular order. After `/clear`, Up-arrow recall lists the new session's prompts first and earlier sessions' prompts after them. If Omar sends two refactoring prompts and then presses `Up` repeatedly, he passes those two before reaching what he typed during the bug fix. Up-arrow recall reaches past sessions of the same project.